An unresolved limit that Anthropic has put on the entity behind a user profile takes one of two forms in the Claude platform's User Profiles API. A `type` of `ban` corresponds to `UserProfileEnforcementActionBan`, and a `type` of `restriction` corresponds to `UserProfileEnforcementActionRestriction`. Because further types may appear, any unfamiliar one should be treated as `restriction`. The union that covers both forms is named `UserProfileEnforcementAction`.